**I'm new to Zoom's API. After one of our meetings ends, I'd like to pull who attended, the poll answers and the Q&A. Where do I look?**

Start with the per-meeting reports in the Zoom Meetings API. According to the Meetings reference in the Zoom plugin for Claude (anthropics/knowledge-work-plugins), `GET /report/meetings/{meetingId}` returns the meeting detail report, with operation ID `reportMeetingDetails`. Four subpaths cover the rest:

```
GET /report/meetings/{meetingId}/participants   reportMeetingParticipants
GET /report/meetings/{meetingId}/polls          reportMeetingPolls
GET /report/meetings/{meetingId}/qa             reportMeetingQA
GET /report/meetings/{meetingId}/survey         reportMeetingSurvey
```

For your case, the participants, polls and Q&A endpoints are the three you need, and the survey endpoint gives the meeting survey report. All paths are relative to `https://api.zoom.us/v2`.